**`keep-coding-instructions` in a Claude Code output style**

`keep-coding-instructions` is a frontmatter field in a custom Claude Code output style, a Markdown file of instructions for Claude's role, tone, and format. Setting it to `true` keeps Claude Code's software engineering instructions alongside your style:

```markdown
---
keep-coding-instructions: true
---
```

Use it when you are changing how Claude communicates but still want it coding the same way. Leave the field out if Claude won't be doing software engineering. Its default is `false`.